**I'm logging the back-and-forth between the primary agent and its subagents in Claude Managed Agents. Which fields tell me who talked to whom?**

Read two event types on the primary thread, the session-level stream at `/v1/sessions/{session_id}/events/stream` in Claude Managed Agents (beta).

When a subagent sends the primary thread's agent a report or a question, you get `agent.thread_message_received`. It names the sender with `from_session_thread_id` and `from_agent_name`, and the message is in `content`.

When the primary thread's agent hands a subagent a task or a follow-up message, you get `agent.thread_message_sent`. It names the recipient with `to_session_thread_id` and `to_agent_name`, again with `content`.

Log the thread ID along with the agent name. The primary thread's agent can call several copies of one subagent, which creates multiple threads associated with a single agent.